**Ending or resuming runs after an interrupt**

After interrupting a Claude Managed Agents session (beta), you decide whether its workflow runs, the agent-written multi-agent programs still open on the server, should end or carry on. Either choice goes through the agent as a plain-language request. Don't assume that the runs pick up by themselves, because they might wait until you ask. If you request a stop, the `result` of each run stopped this way is `{"type": "stopped"}`. Both requests travel in a `user.message` event. This Python example asks for the runs to continue:

```python
client.beta.sessions.events.send(
    session_id,
    events=[
        {
            "type": "user.message",
            "content": [{"type": "text", "text": "Continue your workflow runs."}],
        },
    ],
)
```